The cutover plan for a furniture retailer's stock-lookup agent reads: retire the old connection at noon, then spend the afternoon moving the agent to the new one. The plan counts on the old connection lingering for a few hours.

It will not linger. The connection is an MCP tunnel, which on Claude Platform (research preview) routes traffic to MCP servers in a private network, and retiring one in the Claude Console means archiving it. Archiving has no grace period: the tunnel stops accepting connections at the moment it is archived, and the change is permanent.

The steps belong in the opposite order. Move the agent first and ask it to use one of the MCP server's tools, looking for a tool call followed by its result. Then open the old tunnel's row menu on the MCP tunnels page and select **Archive**.